**Where are the monthly API credits for our Claude Team plan? I can't find them in the Claude app.**

They're shown in the Claude Console. Open the Console organization linked to your Team plan and go to Settings > Billing. All credits are listed there, each with its amount and its expiry date, so that page tells you both how much you have and when it expires.

If you're worried about API calls showing up on your subscription bill, they won't: that API usage is never charged to your Claude plan.